**Worked example: turning a pasted spec sheet into a listing**

This invented case follows the rules of the catalog-listings skill, which guides the merchant agent in Anthropic's `anthropics/commerce-agents` repository when it edits listing content.

An operator (the staff member using the agent) pastes a supplier note for a water bottle. The note says the bottle holds 750 ml and is stainless steel. The current title reads "Amazing Must-Have Bottle", the description mentions that the bottle is blue, and the colour and weight attributes are empty.

**Using the note.** The skill tells Claude to put the pasted facts into the listing in the brand voice, and to list the fields the note does not cover as open questions in the same reply.

**Filling attributes.** Capacity and material come from the operator's material. Colour can be filled because the value already appears elsewhere in the record, in the description. Weight appears nowhere. A typical weight for such a bottle would be merely likely for the type, which the skill calls a fabrication. The field stays blank or gets a one-line question, and the rest of the fix is proposed without waiting for the answer.

**Writing the title.** The skill defines search-friendliness as which record facts the title carries. "Amazing Must-Have" holds no word a buyer would type, so it goes, while capacity and material move forward: "750 ml Stainless Steel Water Bottle, Blue".

**Writing the description.** The proposal is finished text that the operator could approve unchanged. It says what the item is, who it is for, and what the record shows is notable. "Stainless steel" can be stated firmly because an attribute backs it. A phrase such as "the toughest bottle available" has nothing behind it and is left out.